**Getting a structured list of violations instead of prose**

An audit report is actionable when its findings sit under headings like Logo, Color, Legal and Claims and each entry carries the same fields: filename, issue, guideline value, asset value and confidence. To get that shape from a visual asset audit in Claude Cowork, name both the grouping and the fields in the prompt. This works because Claude Opus 5.5 sticks closely to a format instruction of that kind.